**Q: Lost the environment key for our Claude Code self-hosted environment. How do I get it back?**

claude.ai displays that secret only once, so you replace it. Someone with the Owner role goes to the Cloud environments page at claude.ai/admin-settings/cloud-environments, opens your environment's **Configuration** tab, and selects **Issue new key**. Next, roll the new secret out to your runners, the processes that execute sessions on your hosts. Once that is done, the Owner revokes the old secret from that same tab. A planned rotation uses identical steps. If you think the secret leaked, use the suspected-compromise steps in the "Deploy to production" guide instead. Self-hosted environments are a public beta feature of the Team and Enterprise plans.